Asked to speed up a podcast show-notes generator, a developer compiled every Claude API speed technique he could find and planned to try them all. The tool makes one call per episode, with a short prompt and a long written result.

Most latency levers will not earn a place on a given workload, so a short list chosen for the workload's shape, each with a reason, is better than a complete one. Here the wait is long visible output. That points first to an output shape or structured outputs, watching that the shape doesn't cut needed content, and then to fast mode, which gives faster output and costs more. A paid lever that fits stays listed, marked as costing more.

Other entries drop off. Message threads don't suit one-call tasks, and with a short prompt the gain in seconds from prompt caching can be too small to see.